**Q: We're an enterprise about to roll out AI agents. What does the 2026 State of AI Agents Report say we should tackle first?**

The report, published on claude.com, advises enterprises to prioritize technical integration and data infrastructure work upfront. Its phrase is that AI deployment should be treated "as a systems challenge, not just a software purchase." That advice follows from its survey, where integration with existing systems (46%) and data access or data quality (42%) were among the most-cited barriers. The report also predicts that organizations across segments that address the technical side and change management, meaning the human side such as employee resistance and training, at the same time will see faster time-to-value than organizations focused on technology alone.